Diego's transcript viewer struggles when a user opens a very long agent conversation, because his front end receives every message at once. He would like "next" and "previous" buttons that show twenty messages at a time.

Paging is available in `getSessionMessages()`, the TypeScript Agent SDK function that reads messages from a past session. `options.limit` sets the maximum number of messages to return, and `options.offset` sets how many messages to skip from the start. A third option, `options.dir`, names the project directory in which to find the session; all projects are searched when it is omitted. Each of the three defaults to `undefined`.

```typescript
import { getSessionMessages } from "@anthropic-ai/claude-agent-sdk";

async function loadPage(sessionId: string, page: number) {
  return getSessionMessages(sessionId, {
    dir: "/path/to/project",
    limit: 20,
    offset: page * 20
  });
}
```

Page 0 skips nothing, and page 2 skips the first 40 messages.